Drawing up a scorecard for choosing a language model, a technical founder who sells to large industrial clients wants to see which criteria a similar company put first. Presien, a physical AI startup that detects hazards on construction and mining machinery, named two when it evaluated models for its /loop platform. According to Anthropic's case study, the first was reasoning quality across complex, multi-source data; Presien's data spans video, detection events, machine telemetry and policy documents. The second was reliability in multi-step agentic workflows, where the model carries out a chain of actions, that the team could trust and explain to enterprise customers. Presien tested against real worksite data and selected Claude.